After his script grants a colleague a higher Claude spending cap, a data engineer at a retailer wants to save the result in a database table. He needs the column list, so he asks what comes back when a raise is granted.

The Claude API defines the `IncreaseRequestApproveResponse` object for approving a spend limit increase request. It has eleven fields:

```
type: "spend_limit_increase_request"
id: string
actor: SpendLimitIncreaseRequestActor
created_at: string
period: SpendLimitPeriod
resolution: SpendLimitIncreaseRequestResolution or null
resolved_at: string or null
resolved_by: SpendLimitIncreaseRequestResolvedBy or null
spend_limit: SpendLimit or null
spend_summary: SpendSummary or null
status: SpendLimitIncreaseRequestStatus
```

The `type` field defaults to `spend_limit_increase_request`. `actor` says who submitted the request, `resolved_by` says who approved or denied it, and `resolution` says how it was resolved. `created_at` and `resolved_at` are in date-time format.